Code that expects only `text` blocks meets additional block types once a Claude API request declares a server tool, meaning a tool executed by Anthropic. One extra block carries the tool's output; for code execution its type is `bash_code_execution_tool_result`. Another shows which tool Claude called and what input it passed, and its type is `server_tool_use`. This Anthropic Python SDK snippet picks those calls out of a `response` from `client.messages.create`:

```python
for block in response.content:
    if block.type == "server_tool_use":
        print(block.name, block.input)
```